In late July 2025, a developer running a product-description generator for online shops reviews a throttle she wrote months earlier. It paces calls to Claude Sonnet 4 and Claude Opus 4 on the Claude API. She has heard that more capacity is available and wonders whether she must file a request to get it.

Rate limits, the caps on API usage, went up twice that month. Anthropic increased them for Claude Sonnet 4 on July 17, 2025, and for Claude Opus 4 on July 24, 2025. For customers with usage tier 1–4 rate limits, both increases applied immediately, with no action needed. If her account is on one of those tiers, it already has the higher limits, and her remaining work is to revisit the numbers in her own throttle.